# Questions about audiences in workload authorization grants

A workload authorization grant is a short-lived JWT that Anthropic sends to your OAuth authorization server on behalf of an agent in Claude Managed Agents. Your server exchanges it for an access token for your MCP server. The feature is in beta and available by request. Both tokens have an audience, and the two audiences differ.

**What does the grant's `aud` claim hold?**
It is an array with one entry, your authorization server's issuer URL, for example `["https://auth.example.com"]`. The value comes from your own metadata and is reproduced exactly as it appears there.

**Should the access token reuse that audience?**
No. Once every check on the grant has passed, issue a bearer token whose audience is restricted to the `resource` parameter of the token request. For a request with `resource=https%3A%2F%2Fmcp.example.com%2Fmcp`, the token's audience is `https://mcp.example.com/mcp`.

**Where does `resource` come from?**
Anthropic takes it from your protected resource metadata. Before issuing a token, confirm that it identifies an MCP server that this customer is allowed to use.

**What happens when the audience in the grant is wrong?**
The check fails and no token is issued. Your token endpoint answers a failed check with a standard OAuth error, such as `invalid_grant` or `invalid_scope`.

**Does the MCP server need grant-specific validation?**
It does not. The MCP server validates this access token the same way it validates any other access token. Checking the grant is the authorization server's job.